**A note to a colleague picking up the dreams prototype**

Hi Hana,

Here is what you need to run a dream for our research assistant on Claude Managed Agents. A dream is the job where Claude takes a memory store and past session transcripts and builds a reorganized store from them.

First, access. Dreams are in research preview on the Claude API, so we have to request entry at https://claude.com/form/claude-managed-agents. Two beta headers are involved, `managed-agents-2026-04-01` and `dreaming-2026-04-21`. You should also know how data is handled: sessions are stateful resources whose transcripts persist until deleted, and dreams are not eligible for zero data retention (ZDR) apart from self-hosted Managed Agents under Legacy ZDR.

Second, the store. Our assistant has transcripts but has never had a memory store, and a dream needs a pre-existing one to verify, deduplicate and reorganize. Create an empty store and pass its ID as the `memory_store` input.

Third, the model, which is what runs the dreaming pipeline. It must come from this set:

- Haiku: claude-haiku-5-5
- Sonnet: claude-sonnet-5-6, claude-sonnet-5-5, claude-sonnet-5, claude-sonnet-4-6
- Opus: claude-opus-5-6, claude-opus-5-5, claude-opus-5, claude-opus-4-8, claude-opus-4-7
- Fable: claude-fable-5-2, claude-fable-5-1, claude-fable-5

The Python call can leave out `instructions`, which is optional:

```python
dream = client.beta.dreams.create(
    inputs=[
        {"type": "memory_store", "memory_store_id": store_id},
        {"type": "sessions", "session_ids": [session_a, session_b]},
    ],
    model="claude-sonnet-5-6",
)
print(dream.id)  # drm_01...
```

Here `store_id` is the empty store you just made, and the two session variables hold IDs of past sessions. Send me the `drm_` ID when you have it.

Luis